**What an Admin API key can change in a Workspace's privacy settings**

With an Admin API key, one privacy change on a Claude API Workspace is possible: setting `safeguards_storage` to `none`. Two conditions must both hold, namely that the organization is on zero data retention and that no storage gets detached by the change. Anything else calls for an OAuth token, a user's API key or a service account's API key. These rules govern `inference_data_privacy`, a parameter of the beta Create Workspace endpoint that needs the `efs-2026-10-01` beta header value.